**The `permissions` block and review before merge**

The `permissions` block of a Claude Code GitHub Action workflow should grant only what that workflow needs. A daily report that reads commits and issues, for instance, uses the block below, with read access to contents and issues plus `id-token: write`. The companion security practice is to review Claude's changes before merging them.

```yaml
permissions:
  contents: read
  issues: read
  id-token: write
```